**Q: Number formats in initiating-coverage reports?**

Task 5 (Report Assembly) of the initiating-coverage skill, in the equity-research plugin of Anthropic's anthropics/financial-services repository, sets these conventions. Billions are written as $X.XB, such as "$2.5B", and millions as $XXXM, such as "$250M". The writer always specifies YoY (year over year), QoQ (quarter over quarter) or CAGR (compound annual growth rate). Small margin changes are given in basis points, as in "500bps". Years carry "A" for actual ("2024A") or "E" for estimate ("2025E"). Comparisons use "vs." rather than "versus": "Gross margin of 65% vs. 60% in prior year" is the correct form.